**Vault and webhook actions: the CloudTrail exception within Claude Managed Agents**

Vault actions and webhook actions are the Claude Managed Agents IAM actions that AWS CloudTrail treats as Management events (control-plane operations) on Claude Platform on AWS. Both resource kinds hold secrets: vaults contain credentials, and webhooks have signing secrets. For that reason they benefit from default-on audit logging. Every other Claude Managed Agents action is a Data event, CloudTrail's class for high-volume, data-plane operations.